**Blocking plugin MCP servers in Claude Desktop**

To block particular plugin MCP (Model Context Protocol) servers, a Claude Desktop administrator supplies an array of objects, each carrying a `serverUrl` string. Release v2.16120.0 (2026-09-29) added this block list. In a local configuration file or bootstrap remote configuration, the array goes under `mcp`:

```json
{
  "mcp": {
    "deniedPluginServers": [
      {
        "serverUrl": "<string>"
      }
    ]
  }
}
```

With MDM deployment by plist or registry, the list has a longer name than its JSON counterpart: `deniedPluginMcpServers`.